**A quick test for names that never merged**

A graduate student has turned several related papers into a graph with Claude and wants to know whether duplicate names were merged, without reading every node. Her plot shows a few small clusters floating apart from the main body.

The Claude Cookbook knowledge graph guide checks this by counting connected components, the groups of nodes joined by edges. With the graph `G` held as a NetworkX `MultiDiGraph` in Python:

```python
print(f"Connected components: {nx.number_weakly_connected_components(G)}")
```

For the guide's corpus of overlapping documents, a single connected component means entity resolution, the merging of name variants into canonical nodes, did its job. Fragmented islands indicate variants that should have merged but didn't. The guide's six Apollo summaries produced 21 nodes, 44 edges and 1 component. Her floating clusters are where she should look for unmerged aliases.